**How long does Claude Code let a hook run, and can I change it?**

Set the hook's `timeout` field to change the limit. Without it, the default depends on the hook type:

* Command, HTTP, and MCP tool hooks get 600 seconds.
* Prompt hooks get 30 seconds.
* Agent hooks get 60 seconds.

Several events have defaults of their own. `UserPromptSubmit`, `Interrupt`, `PreModelSwitch`, and `PostModelSwitch` allow 30 seconds, and `MessageDisplay` allows 10 seconds. `SessionEnd` is the tightest: its hooks share a single budget of 1.5 seconds. So a command hook on `UserPromptSubmit` has 30 seconds by default, far less than the 600 seconds its type normally gets.